Field laptops at a surveying company often sit on tightly filtered site networks. Ingrid, who images them, has turned off telemetry and updates, yet test machines still pull files from Anthropic, and she wants to know what the files are.

Her deployment is Claude Desktop on third-party (3P) on Amazon Bedrock, without the Enterprise Admin Console. In that setup, and in the same setup on Google Cloud's Agent Platform, devices download the workspace and the Claude CLI from Anthropic. With the standard installer, the VM workspace bundle and the Claude CLI binary come from `downloads.claude.ai` at session start, and this connection remains even after all six connections that can be turned off have been turned off.

Devices with the offline installer don't need this download. Ingrid can either let standard-installer laptops reach `downloads.claude.ai` or build her image with the offline installer.